Seven tools in Tableau's Claude marketplace connector concern views and custom views. For data, there are `get-view-data` and `get-custom-view-data`. For images, the pair is `get-view-image` and `get-custom-view-image`. Listing is handled under the names `list-views` and `list-custom-views`, and the seventh tool is `get-view`. Four of them are view tools and three are custom view tools, all included in the Tableau plugin for Claude.